Build with WordPress is a plugin listed in the Claude plugin marketplace on claude.com, at claude.com/marketplace/plugins/build-with-wordpress. Its listing describes its job as crafting production-grade WordPress sites and applications. The stated range of the plugin covers "everything from themes and plugins to commerce and deployment," so it addresses both the code that makes up a WordPress project and the step of deploying it.